Users of a screenwriting companion on Claude Mythos 5.2 see "Something went wrong, try again" after revising an early scene. They press the button five or six times, the app resends the same payload, and the same 400 returns.

The message says the thinking block is "bound to a different conversation". It comes from the Claude API's history-editing check: the system prompt, tool list or an earlier message changed after that block was produced. An identical body never clears it, so the button must send something different. There are two options:

- Strip the named thinking block and every later one, then retry once. Strip all of them if the history has `role: "system"` messages or two same-role messages in a row.
- Resend with `thinking.block_binding.prefix_mismatch_behavior: "drop_block"` under the beta `thinking-binding-controls-2026-08-01`.

Both only rescue the current conversation. The developer then changes the harness so it stops editing history.